# What a Claude Code plugin is made of

A Claude Code plugin is a directory that gathers skills, agents, hooks, MCP servers, or other components, and Claude Code installs and loads that directory as a single unit.

Two kinds of content live in the directory. The first is the manifest, which a plugin usually has. It is a JSON file at `.claude-plugin/plugin.json`. The manifest supplies the plugin's name, and it can also carry a version, a description, and other metadata.

The second kind is the components, which are what the plugin adds to Claude Code. They include:

- **Skills.** A skill is a set of instructions in a `SKILL.md` file. Claude loads it when it is relevant, and you can also run it yourself as a command.
- **Agents.** An agent is a subagent definition, which gives Claude something it can delegate work to.
- **Hooks.** A hook is a command that Claude Code runs at a point in its lifecycle, for example after every edit.
- **MCP servers.** These are tool servers that Claude Code connects to for as long as the plugin is enabled.

A plugin can reach your machine in three ways. The most common route is a marketplace, a catalog that lists plugins and records where each one can be fetched. A marketplace isn't required, though. If someone hands you a plugin as a folder, Claude Code can load it from there, and you can also build a plugin yourself.